To hand an agent GAAP formatting rules and an ISO-8601 date convention ahead of its first Claude Managed Agents session, you need somewhere persistent to put them and a document that holds them. The document must stay within 100 kB (roughly 25k tokens). In Python, create the container, a beta memory store, and pass its `id` to the call that adds the document:

```python
store = client.beta.memory_stores.create(
    name="User Preferences",
    description="Per-user preferences and project context.",
)
client.beta.memory_stores.memories.create(
    store.id,
    path="/formatting_standards.md",
    content="All reports use GAAP formatting. Dates are ISO-8601...",
)
```

Pre-loading can be skipped. When you want it, the method is `client.beta.memory_stores.memories.create`.